**Q: I heard the Anthropic and Andela webinar has advice on writing a Claude scheduled task that can run unattended, something like five habits. Is that right?**

That's right. The webinar "Scheduled tasks: hand Claude the work you repeat every week," scheduled for Dec 22, 2026, teaches five habits under the heading "How to write a task that runs well without you." A scheduled task is recurring work that Claude runs on a schedule while the user is away. Anthropic's page for the event names three of the five habits: asking for drafts, reporting on quiet days and keeping track of what's done. The page does not name the remaining two.